**A teammate told me the Zoom plugin's macOS Video SDK skill comes with a short checklist for preflight checks and debugging. Is that right, and where is it?**

Your teammate is right. The `zoom-video-sdk-macos` skill, which sits in the partner-built Zoom plugin in Anthropic's knowledge-work-plugins repository, includes a file called `RUNBOOK.md`. The skill's SKILL.md links to it under the "Operations" heading and describes it as a "5-minute preflight and debugging checklist." It is separate from the skill's numbered "Start Here" reading list, so you won't find it among those nine files. That list ends with a different file, `troubleshooting/common-issues.md`.